**Q: I want a "Connect Zoom" button in my web app. What does the server actually do when someone clicks it?**

The SaaS OAuth guide in the partner-built Zoom plugin (Anthropic's knowledge-work-plugins repository) starts user authorization from a `/connect-zoom` route. The route generates a state value, saves it in the session as `req.session.oauthState`, and redirects the user to `https://zoom.us/oauth/authorize` with four query parameters: `response_type=code`, `client_id`, `redirect_uri` and `state`.

```javascript
app.get('/connect-zoom', (req, res) => {
  const state = generateSecureState();
  req.session.oauthState = state;
  
  res.redirect(
    `https://zoom.us/oauth/authorize?` +
    `response_type=code&` +
    `client_id=${CLIENT_ID}&` +
    `redirect_uri=${REDIRECT_URI}&` +
    `state=${state}`
  );
});
```